After a deployment restarted the PHP process behind a podcast show-notes generator, the agent sat doing nothing. It had requested permission for a tool call just before the restart, and the new process only watched for fresh events.

In Claude Managed Agents (PHP SDK 1.0.0+, `$client->beta` namespace), a tool call whose `evaluatedPermission` is `ask` is paused until your code sends a tool confirmation of allow or deny. Reconnecting does not remove that duty. Answer paused calls on the live stream, and also search the listed history for any `ask` that has neither a confirmation nor a result, and answer that too:

```php
use Anthropic\Beta\Sessions\Events\ManagedAgentsUserToolConfirmationEventParams;

$client->beta->sessions->events->send(
    $session->id,
    events: [
        ManagedAgentsUserToolConfirmationEventParams::with(
            result: approve($event) ? 'allow' : 'deny',
            toolUseID: $event->id,
        ),
    ],
);
```

Here `$event` is the paused `agent.tool_use` or `agent.mcp_tool_use` event. You write `approve()` yourself, asking a person or applying a rule. Deny when the run is unattended.